# Decision guide: Is privacy mode in Claude's Personal Finance available to you?

Privacy mode lets a person open Personal Finance in Claude without the balances being shown to everyone nearby. The Claude changelog announced it on December 18, 2026, as a beta feature for individual accounts. Three questions show whether a given user meets the stated conditions.

**1. Which plan is the account on?** Privacy mode comes as part of Personal Finance, and Personal Finance is in beta on the Pro, Max, and Ultra plans. An account on one of those three plans meets the plan condition.

**2. Is the user in the US?** The Personal Finance beta on those plans is offered in the US.

**3. Which device will be used?** Four platforms are supported, and two of them carry a version requirement:

- Privacy mode works on the web.
- It works on desktop.
- On Android, the operating system must be Android 13 or later.
- On iPhone, the app must be the latest version.

**Applying the questions.** Consider a Max subscriber in the US whose phone runs a version of Android older than 13. The plan and country conditions are met, but the phone falls below the requirement. The web and desktop are still supported options for this person. On either one, the setting is switched on at Personal Finance > 3 dots menu > Turn on privacy mode.